**An identity provider the internet can't see**

A wind-farm monitoring vendor runs its OIDC identity provider on a private network. The developer connecting its workloads to Claude is considering a small public proxy just so Anthropic can download the signing keys.

The proxy is unnecessary. A Workload Identity Federation (WIF) federation issuer, the record that registers a provider with your organization, has a `jwks` field with three forms:

- `{"type": "inline", "keys": [...]}` uploads the key set, for providers that aren't reachable from the public internet. This one suits the vendor.
- `{"type": "discovery"}` applies when the provider serves `/.well-known/openid-configuration` at the issuer URL.
- `{"type": "explicit_url", "url": "..."}` points straight at a JWKS endpoint.

The chosen value is passed as `jwks` when creating the issuer through the Admin API, in Python with `client.organization.federation.issuers.create`. That call requires an OAuth token with the `org:admin` scope.